**Q: I've written my Claude support prompt as separate Python constants: company info, product info, sample chats, rules. How do I put them back together, and in what order?**

Join them into one string. Anthropic's Acme Insurance chatbot for the Claude API uses `" ".join(...)`, which puts a space between the pieces:

```python
TASK_SPECIFIC_INSTRUCTIONS = " ".join(
    [
        STATIC_GREETINGS_AND_GENERAL,
        STATIC_CAR_INSURANCE,
        STATIC_ELECTRIC_CAR_INSURANCE,
        EXAMPLES,
        ADDITIONAL_GUARDRAILS,
    ]
)
```

The three `STATIC_` constants come first and hold the fixed company overview and the two product descriptions. `EXAMPLES`, the sample customer conversations, follows. `ADDITIONAL_GUARDRAILS`, the numbered dos and don'ts, goes last. The result, `TASK_SPECIFIC_INSTRUCTIONS`, is the single string used as the prompt.